Which workspace does a minted OAuth access token belong to when its rule covers several? The caller decides at exchange time, picking one workspace from those where the rule is enabled, and the token is scoped to that workspace alone. This behavior applies to Claude API federation rules enabled for more than one workspace. These are the authorization rules that link an external OIDC identity to Anthropic, and the beta Get Federation Rule endpoint returns them as `BetaFederationRule` objects.